**Sprint backlog: Enterprise Frontier Safeguards setup**

These tickets cover Enterprise Frontier Safeguards (EFS, in beta) for Claude Platform on AWS. The setup is done in the Claude Console, which is opened from the AWS Console, and has three parts: add cloud resources, turn on EFS for a workspace, and check the setup.

| Ticket | Owner | Done when |
| --- | --- | --- |
| 1. Confirm prerequisites | Organization Admin | The Admin role in the Claude Console, EFS access for the organization, and IAM permissions for the IAM principal are all in place. |
| 2. Choose bucket location | Whole team | A cloud account and a supported AWS region are recorded for the Amazon S3 bucket. Anthropic's recommendation is `us-east-1`. |
| 3. Request RCP exception | Whole team | If resource control policies (RCPs) in the AWS organization block outside accounts, an exception for Anthropic's AWS account has been requested. |
| 4. Run the setup file | Cloud admin | The Amazon S3 setup file from the Claude Console has created the bucket and a key and given Anthropic access. |
| 5. Connect the bucket | Organization Admin | The bucket is connected in the Claude Console. |
| 6. Turn on EFS | Organization Admin | EFS is on for each workspace that should use it, and any key is attached. |
| 7. Check the setup | Whole team | The third part of setup is complete. |
| 8. Name reviewers | Whole team | The people who will review Safety Cases after setup are identified. |

Tickets 1 and 2 belong before setup starts, and ticket 3 should be raised early. Tickets 4 and 5 cover cloud resources, meaning storage buckets and encryption keys. Ticket 6 applies workspace by workspace.